A Go developer at a ferry-ticketing company logs how long each memory cleanup of the passenger-help agent takes, then treats minutes as a stand-in for spend. He would rather record real token counts.

The cleanup runs as a dream, the research preview job in Claude Managed Agents that rebuilds a memory store from past sessions. The dream resource reports exact totals in `usage`, which C# and Go spell `Usage`. Those tokens are billed at standard API token rates for the selected model, so he can log `Usage` and retire the timer. The Python SDK equivalent looks like this:

```python
dream = client.beta.dreams.retrieve(dream.id)
print(dream.status, dream.usage.input_tokens)
```

The values update while the dream is `running`. After a cancellation they might keep changing for a few seconds, so he should poll until they stabilize to get the final count.